# Review comments on a Claude Code settings change

A pull request proposes three settings for a project whose developers use Claude Code 2.1.361 (January 6, 2027) in terminals on macOS and Windows:

- deny `ExitWorktree`, to hold Claude within `.claude/worktrees/`
- deny Bash in the worktree's `permissions.deny` rules
- lower `cleanupPeriodDays` in the project's settings, to trim saved sessions everywhere

It also denies reading on a build folder that stays writable in the macOS sandbox.

**On `ExitWorktree`:** this rule alone stopped confining Claude in 2.1.361, except in Claude Desktop. The team works in terminals, so deny `EnterWorktree` too.

**On the Bash deny:** `EnterWorktree` was changed to apply a worktree's `permissions.deny` rules on entry, naming all but the edit rules. For the Windows developers, a Bash deny there turns PowerShell off. Please confirm that this is intended.

**On `cleanupPeriodDays`:** a shorter value in project settings no longer shortens retention for other projects' sessions. Anyone who wants it across all projects has to set it in `~/.claude/settings.json`.

**On the build folder:** since this release, `mv`, `rmdir` and saves by rename fail on macOS in a writable folder denied for reading. If the build needs them, list the folder in `sandbox.filesystem.allowRead`.

**Before merging:** run `/sandbox`. The release improved it to report when files are open to commands and to name login files that commands can read.